**Why didn't the MCP version change after an update?**

*I've maintained integrations for years, and I assumed every change to the Model Context Protocol spec would bump its version. Something in the current spec was updated, yet the identifier is the same. Is that an oversight?*

It's intentional. The Model Context Protocol does not increment its version identifier when an update keeps backwards compatibility. The `YYYY-MM-DD` identifier records the last date of backwards incompatible changes, so only a breaking change moves it. The reason is interoperability: the protocol can take incremental improvements while clients and servers keep working together. In practice, a revision marked Current, meaning the one that is ready for use, may keep receiving compatible changes under the same date string.